**One user question equals one conversation's worth of tokens, right? I'm forecasting spend for an orchestration mode on the Claude API.**

That assumption will understate your costs. An orchestration mode is a session-level switch under which the model hands substantive work to parallel subagents by default, and this fan-out multiplies token usage. A single request from your user can spawn many subagent conversations. In Anthropic's Python example, one call to the Workflow tool (the tool that launches the subagents) may queue up to 200 subtasks, and each subagent may take up to 15 turns. Forecast with the fan-out in mind, and turn the mode on only for work that justifies the cost.